The Agent SDK Development Plugin's README shows an example TypeScript workflow in five steps. The developer creates a project:

```bash
/new-sdk-app code-reviewer-agent
```

After answering the command's questions (TypeScript, a coding agent for code review, a basic starting point), the developer lets it verify the setup automatically with `agent-sdk-verifier-ts`. Then the API key is set and the agent is run:

```bash
echo "ANTHROPIC_API_KEY=your_key_here" > .env
npm start
```

Following later changes, the developer asks "Verify my SDK application".